**Decision Guide: Does WooCommerce Sales & CRO - Automations.app Fit the Job?**

These questions compare a store's needs with what the Claude marketplace listing says about the WooCommerce Sales & CRO - Automations.app plugin.

*Is the store built on WooCommerce?* The plugin is aimed at Woo (WooCommerce) stores, and its ten skills are described as WordPress ecommerce skills.

*Is it unclear where shoppers are leaving?* That question matches the plugin's audit. Given a store URL, the audit looks for where shoppers drop off.

*Do shipping or payments misbehave at checkout?* Troubleshooting for shipping and payment is among the topics the skills address, and it extends to both Checkout Blocks and classic checkout.

*Is the concern about coupons or the catalog?* Coupon profitability and product variations are both named topics, alongside conversion rate optimization (CRO).

*Does a vendor recommendation in the results matter to you?* The listing carries this disclosure: "Results may recommend a free signup for Poptin’s own service or mention its paid plans." Anyone reading the plugin's output should therefore expect that Poptin's service can come up in either of two ways, as a suggestion to sign up at no cost or as a reference to plans that cost money. The wording is "may," so the listing presents these mentions as possible and does not say they appear in every result.